A deal that has seen no activity for 14+ days counts as stalled, and so does one still open after its close date has passed. How fast a business responds is measured from the moment a contact is created to its first logged activity. Closed-won deals over resolved deals gives the win rate, and the median create-to-close days among won deals alone gives the cycle time. These HubSpot definitions belong to the growth-pulse skill of Anthropic's Small Business plugin, set out in its data-sources reference.